A product manager skims pull request threads to see what is close to shipping. Long reviews force her to scroll past pages of commentary just to find the verdict.

The `review-pr` slash command in the anthropics/claude-cookbooks repository handles this when it posts to GitHub. It tells Claude to wrap the Detailed Review section in a collapsible `<details>` tag to reduce noise. Its posting template folds the Actionable Feedback list the same way, with a `<summary>` line as the label:

```markdown
## PR Review

**Recommendation**: APPROVE | REQUEST_CHANGES | COMMENT

### Summary
[summary]

<details>
<summary>Actionable Feedback (N items)</summary>

- [ ] items...

</details>

<details>
<summary>Detailed Review</summary>

[full review content]

</details>
```

The Recommendation and the Summary sit outside both `<details>` blocks, so they stay visible while the checklist and the full review are collapsed.